**Q: Any numbers showing Modern Web Guidance helps?**

There are figures in the plugin's own listing in the Claude marketplace. According to the evaluation results cited there, agents improved from roughly 50–57% accuracy without the guidance to 78–88% with it. Both figures are given as ranges. These numbers are the listing's claim about Modern Web Guidance, a plugin that embeds up-to-date web platform expertise into a coding agent's context, and they compare agents working with that guidance against agents working without it.